Someone who has a build already in place may want it explained, want its real behavior checked against the end goal, and want suggested improvements that rest on evidence without going beyond the scope. The Claude marketplace listing for Does It Make Sense? describes exactly that work: "Explain an existing build, trace actual behavior back to the end goal, and recommend evidence-backed refinements within scope."